An engineer building a warehouse inventory assistant estimates request size with a helper that deletes all of Claude's reasoning first, on the assumption that reasoning is never part of the input. His estimates could come out too low.

In token counting on the Claude API, thinking in the current assistant turn does count toward input tokens. Thinking is the reasoning Claude places in `thinking` content blocks. Only previous turns have a model-dependent rule: their thinking blocks count on models that keep all prior turns, and the API strips them on models that keep only the last turn.

The fix is to retire the helper and send the messages, current-turn thinking included, to the token counting endpoint, `client.messages.count_tokens` in the Python SDK. The `input_tokens` value it returns is an estimate, and actual usage at message creation might differ by a small amount.